**Q: Am I right that lowering `MAX_KEY_AGE_SECONDS` in the Claude Tag gateway sample has a cost, namely that the gateway stops answering sooner when the issuer is unreachable?**

You are. `MAX_KEY_AGE_SECONDS`, in `gateway/constants.py` of anthropics/claude-tag-wif-gateway-sample, is the key age limit: how long an issuer's signing keys are trusted after the last successful fetch, one hour in the sample. Once it passes, the gateway answers 503 for that issuer's tokens until a fetch succeeds.

The setting is a trade-off. A shorter limit cuts how long a withdrawn key stays accepted while the issuer cannot be reached. A longer limit keeps the gateway answering through a longer outage. The README says to set it to suit your own risk before production use.